**Q: I've got a huge codebase to feed an agent. How do I get a million-token context window in a Python Agent SDK session?**

Choose it through the `model` field of `ClaudeAgentOptions`, in one of two ways. The first is to name a model that has the 1M-token context window by default, such as `claude-opus-5-5`. Be aware that `claude-opus-5-5` sessions compact near 400K tokens by default. The second is to name the `[1m]` variant of a model that has one, such as `claude-opus-4-6[1m]`.

```python
from claude_agent_sdk import ClaudeAgentOptions

# 1M window by default
options = ClaudeAgentOptions(model="claude-opus-5-5")

# [1m] variant
options = ClaudeAgentOptions(model="claude-opus-4-6[1m]")
```

The `[1m]` suffix is part of the model string and applies only to models that have such a variant.